A platform lead at a game studio wants one file that settles everything about plugins in Claude Code. Engineers should install only from Anthropic's official catalog or the studio's own, everyone should have the formatter and the deploy helper switched on, and nobody should load a plugin from a loose folder.

One managed settings policy covers the whole list:

```json
{
  "strictKnownMarketplaces": [
    { "source": "github", "repo": "anthropics/claude-plugins-official" },
    { "source": "github", "repo": "your-org/*" },
    { "source": "skills-dir" }
  ],
  "extraKnownMarketplaces": {
    "claude-plugins-official": {
      "source": { "source": "github", "repo": "anthropics/claude-plugins-official" }
    },
    "your-marketplace": {
      "source": { "source": "github", "repo": "your-org/your-marketplace" },
      "autoUpdate": true
    }
  },
  "enabledPlugins": {
    "code-formatter@your-marketplace": true,
    "deploy-helper@your-marketplace": true
  },
  "disableSideloadFlags": true
}
```

`strictKnownMarketplaces` is the allowlist of marketplace (plugin catalog) sources. `extraKnownMarketplaces` registers both marketplaces on each machine, `enabledPlugins` force-enables the two plugins, and `disableSideloadFlags` makes Claude Code reject `--plugin-dir`. The `skills-dir` entry keeps skills-directory plugins loading. The owner wildcard `your-org/*` matches every repository under that GitHub owner and requires Claude Code v2.1.223 or later.